**Q: Someone told me I can skip the RGB conversion step entirely if I render Zoom video on Linux with SDL2. True?**

That matches what the Zoom plugin's Video SDK Linux guide says. It names native support for YUV textures as the advantage of SDL2, so no YUV-to-RGB conversion is needed. Zoom's raw video arrives as YUV420 (I420) frames with separate Y, U and V planes, and the guide's SDL2 example uploads those planes straight into a texture. Its Qt and GTK examples, by contrast, each convert the frame into an RGB buffer before drawing. In the guide's performance table, the SDL2 YUV texture method is rated very fast and simple.